**Setting up a task that runs in a folder on your computer**

To schedule Claude against a local folder (Claude Desktop 1.1.5368 or later), you supply a name, instructions, the folder, a schedule preset in the **Trigger** card, and a permission mode and model. Switch on **Only on this computer**, found under **Advanced settings** on the **General** tab. **Create** stays disabled without a **Local folder**, and an untrusted folder brings a trust prompt. All of this happens in Claude Code Desktop's **New scheduled task** dialog, reached from **Scheduled** in the **Code** tab's sidebar or **More** menu, then **New task** or **New** (and **Set up manually** if that menu opens).